**Logging implementation of Zoom Meeting SDK callbacks**

The logging implementation is the pattern that the Zoom plugin's Windows Meeting SDK guide (`anthropics/knowledge-work-plugins`) recommends for debugging. It adds a basic `std::cout` line to a listener callback so the developer can see when it fires. In the guide's examples, `onZoomIdentityExpired()` reports that the JWT token needs to be regenerated, and `onMeetingStatisticsWarningNotification` prints the warning type after casting it with `static_cast<int>(type)`.

```cpp
void AuthServiceEventListener::onZoomIdentityExpired() {
    std::cout << "[AUTH] Zoom identity expired! Need to regenerate JWT token." << std::endl;
}

void MeetingServiceEventListener::onMeetingStatisticsWarningNotification(StatisticsWarningType type) {
    std::cout << "[MEETING] Statistics warning: " << static_cast<int>(type) << std::endl;
}
```